More ticket categories mean more examples, and a Claude classification prompt can grow hard to manage as they accumulate. An intent is the category that describes what the customer wants. At 20 or more intents, a developer can consider dividing the work among several classifiers arranged in levels, so that no one prompt carries the whole set. This alternative is a hierarchical classification system, also described as a taxonomic hierarchy.